The Claude for commerce shopping agent, the customer-facing agent of the open-source commerce blueprint on Claude, handles product discovery through checkout hand-off. It searches the catalog, compares finalists, and converts a described need into a shortlist and a recommendation. It also plans a coordinated set of items toward a goal such as a trip, an event, or a room, fitted to a budget. Finally, it fills the cart and hands off to your checkout.